While setting up her organization's proxy for Claude Code, an IT administrator added Anthropic's API host to the shared configuration, reasoning that sessions surely need it. Now the proxy's log fills with `agent_proxy_forward_complete` lines whose `http_status` is 401.

That addition can be the cause. In the self-hosted Agent Proxy, bundles hold credentials and allowed domains, and these repeated 401 lines can come from a bundle credential for `api.anthropic.com`. They can also come from listing that host in a bundle's allowed domains when the runner, which runs the sessions, registers directly instead of through the proxy. She fixes it by going through the bundles and removing `api.anthropic.com` from both their credentials and their allowed domains.